`docker compose down -v` deletes the database of a self-hosted Claude Managed Agents deployment on Docker Compose, and after an upgrade it does so from either of two places. The old release's Compose directory and the new release's `compose` directory both control one and the same stack. Running the command in the old directory therefore removes the database that the upgraded server is using, just as running it in the new directory would.